**Q: I'm filling in a table of which Claude products support ZDR. I put Claude for Excel down as "yes," same as Claude Code. Correct?**

Change that cell to "no." Claude for Excel is not currently eligible for zero data retention (ZDR), the arrangement under which Anthropic doesn't store prompts and responses at rest after the API response is returned, except where needed to comply with law or combat misuse.

Eligibility differs between products and features. Claude Code does qualify, under two conditional offerings: pay-as-you-go API keys from a Commercial organization with a Legacy ZDR arrangement for the Claude API, or Claude Enterprise once Anthropic has enabled ZDR for Claude Code on Claude Enterprise for the organization.